**Headers of Get Session Resource**

Get Session Resource, the Claude API beta endpoint at `GET /v1/sessions/{session_id}/resources/{resource_id}`, accepts three headers, and each is listed as optional:

- `anthropic-version` is a string.
- `anthropic-beta` is an array of `AnthropicBeta` values.
- `anthropic-workspace-id` is a string.

Of the three, only `anthropic-beta` has an array type. The endpoint retrieves one resource of a Managed Agents session.